**Q: Our CFO assumes the main thing holding companies back from AI agents is that nobody can show a return on investment. Does the survey data support that?**

The 2026 State of AI Agents Report points the other way. Unclear ROI (return on investment) or business case was the least-cited of the seven challenges listed, named by 20% of respondents as something their organization had encountered or anticipated in deploying AI agents. The top three were integration with existing systems (46%), cost of implementation (43%) and data access or data quality (42%). Between those and ROI sat security or compliance concerns at 40%, employee resistance or training needs at 39%, and lack of internal expertise or skills at 35%.